The reg-gap-analysis skill in the ai-governance-legal plugin (Anthropic's anthropics/claude-for-legal repository) observes that "new" AI laws are not all equally new. Some largely restate existing legal principles, such as consumer protection, anti-discrimination and sectoral risk management, and apply them to AI. Others create genuinely new obligations. The skill therefore has Claude identify the delta, meaning the difference from what the company already does, and not the full text of the law.